`wait` is the name, and `wait_20261101` the type, of the tool that async tools on the Messages API require in `tools`. Its entry has those two fields only, with no `description` and no `input_schema`. Supported models (Claude Opus 4.8 and newer) call it when they have nothing else to do or say until a slow tool's result arrives, and the application answers the call. No beta header of its own is needed. A request that includes the wait tool returns a 400 error on an older model.

```json
{ "type": "wait_20261101", "name": "wait" }
```